**Scenario: a new contact takes over a linked account**

An illustrative customer, a design agency, uses an app with linked billing in Claude Platform OAuth. Its user profile already has a connection, the record tying that profile to the agency's Claude organization. A newly hired operations manager starts the linking flow while signed in to a Claude account that can't approve for that organization.

Two outcomes are possible. The approval page may have no organization to offer, and clicking the button back to the app produces `access_denied`. Alternatively the app receives `user_profile_already_linked`. Here it gets the second, with a description starting `This user profile already has an active connection`.

A developer suggests unlinking the profile so the manager can proceed. That would stop billing the agency, and the cause may be nothing more than the account the manager used. The team asks the agency whether it wants to move to another organization.

- **The agency stays.** The connection remains as it is. Should the app still need an approval, a person with the Admin or Billing role in the linked organization gives it with the same profile.
- **The agency moves.** The team follows the procedure for moving a customer to another organization.

The agency's manager also asks how settled the feature is. Claude Platform OAuth is a Beta Service: prerelease software whose endpoints, parameters and behavior can change during the beta, and which might not be suitable for production use. On the Claude API side, the app's requests that send `billing_policy` need the beta header `user-profiles-billing-2026-10-01`, and its other requests don't.